Deployments for scheduled runs in Claude Managed Agents (beta) have two kinds of content. The first is everything a session needs: the agent, the environment and, optionally, files, GitHub repositories, memory stores and vaults. The second is what makes it recur: a `schedule` that says when to fire, and `initial_events`, the events that kick off each run. Both kinds are bundled into the one deployment.